**Q: The example thresholds in Anthropic's financial-statements skill use one flat 10% cutoff for every line, right?**

No, the examples are scaled by line item size, and 10% applies only to the middle tier. The financial-statements skill, part of the finance plugin in anthropics/knowledge-work-plugins, gives three tiers of materiality thresholds, the cutoffs for deciding which variances require investigation. Line items over $10M get a $500K dollar threshold and a 5% percentage threshold. Items of $1M to $10M get $100K and 10%. Items under $1M get $50K and 15%. Larger lines therefore carry a higher dollar threshold and a lower percentage threshold. The skill labels these figures as examples that should be adjusted for your organization.